**I saw that an admin minted a proxy key for our runner pool. Can't someone use that to add runners, or copy it out of the log?**

Neither is possible. The Compliance API activity `claude_code_runner_pool_proxy_key_minted` records that an administrator minted an agent proxy key for a self-hosted Claude Code runner pool. An agent proxy key is what a customer-run agent proxy trades for short-lived proxy tokens, and it cannot register runners. Runners join a pool with a different credential, the registration key, whose minting shows up as `claude_code_runner_pool_secret_minted`. As for the log, the agent proxy key itself is never recorded, so the activity shows that a key was minted without exposing it.